For tidiness, a language school's developer decides to list every site that Claude already uses from Slack, starting with the class-booking service. Afterward Claude can view schedules but can't submit bookings.

Until then, only the environment's network setting had permitted that traffic. In the Claude Tag API (beta, Claude Enterprise organizations only), adding an allow entry to a Bundle can take such access away. An allow entry created without `methods` limits its hosts to `GET`, `HEAD` and `OPTIONS`. A `POST` to one of those hosts is then refused unless a different allow entry or a credential matches it. This Python SDK call replaces the method list with one that includes `POST`:

```python
import anthropic

client = anthropic.Anthropic()

domain = client.beta.organization.claude_tag.bundles.domains.update(
    "apr_01Tk7mWb4XcQ9dF2yLs8Vn3e",
    bundle_id="capp_011CZkZjLP1cWxj5EtMmdgbq",
    match={"methods": ["GET", "HEAD", "OPTIONS", "POST"]},
)
```